**Can I reuse my message slice in a beta batch?**

*I have a helper that returns `[]anthropic.MessageParam`, and it works fine for my normal Claude batches. After switching to the beta batch types in Go, the compiler rejects it at the `Messages` field. Why?*

The element type is different on the beta side. In the Claude Go SDK, a regular Message Batch request uses `MessageBatchNewParamsRequestParams`, whose `Messages` field takes `MessageParam` values. A batch sent through `client.Beta.Messages.Batches` uses `BetaMessageBatchNewParamsRequestParams`, and there the `Messages` are `BetaMessageParam` values.

Your helper therefore produces the right type for non-beta batches and the wrong one for beta batches. Give the beta path its own helper that returns `[]anthropic.BetaMessageParam`, and keep the existing function for anything that still goes through `client.Messages.Batches`.